# Worked example: claiming a spare process with the TypeScript Agent SDK

`SpareProcess` is the alpha handle that `prewarm()` returns in TypeScript Agent SDK v0.3.282 or later. The function below claims one and reports which of three outcomes occurred.

```typescript
async function runOnSpare(spare: SpareProcess, cwd: string, prompt: string) {
  const q = spare.claim({
    prompt,
    options: { cwd, model: "claude-opus-4-6" },
  });

  const outcome = spare.claimed.then(
    () => "accepted",
    (err) =>
      String(err.message).startsWith("option_not_applied")
        ? "option_missing"
        : "not_run",
  );

  try {
    for await (const message of q) console.log(message);
  } catch (err) {
    if ((await outcome) !== "not_run") throw err;
  }
  return outcome;
}
```

**The claim.** `claim()` needs no `await`: it returns a `Query` synchronously, after being given the required `options.cwd` and the first message. It works once per spare. This call sets `model`; `additionalDirectories`, `permissionMode`, `maxThinkingTokens`, `settings`, `appendSystemPrompt`, `title`, `agents` and `env` are also available.

**`"accepted"`.** Once Claude Code accepts, `claimed` resolves with `cwd`, `sessionId`, `sdkMcpSettled` and an optional `parkedMs`.

**`"option_missing"`.** A rejection message beginning with `option_not_applied` means that the session is running, though without the requested `model` or `maxThinkingTokens`.

**`"not_run"`.** Every other rejection, whether from a refusal or from a process that exited or was closed first, means that the prompt hasn't run. The caller should start the session with `query()` instead.

**The try block.** Claude Code can refuse a claim, for instance when the folder doesn't exist or its project settings set `env`, `agent`, or `model`. The prompt already sent then gets an error result whose text starts with `not_claimed`, and the query throws. The try block lets the function continue past that throw.